An unflagged session on a self-hosted Claude Managed Agents server is not proof that the agent behaved safely, and a flagged one may be a mistake. The reviewing model, Claude Haiku 5.5, can overlook risky acts or raise a flag in error, and very large sessions are left out of checks. These caveats apply to risk detection, which in addition is unavailable on some servers.